**Claude Haiku 4.5, thinking on, advisor caching on. What else must I set?**

Set `clear_thinking`, the context editing option for thinking blocks, to `keep: "all"`. In the advisor tool (beta, Messages API), any other `keep` value shifts the advisor's quoted transcript every turn, which causes misses in the advisor-side cache enabled by the tool's `caching` field. The damage is higher cost only. Advice quality is unaffected.

Your model triggers this by default. With thinking on and no explicit `clear_thinking` configuration, these models use `keep: {type: "thinking_turns", value: 1}`:

- Opus models before Claude Opus 4.5
- Sonnet models before Claude Sonnet 4.6
- Haiku models through Claude Haiku 4.5